To have Claude plan first and then run without permission prompts in the TypeScript Claude Agent SDK, the session has to be prepared when it begins. Start in `plan` mode with `allowDangerouslySkipPermissions: true` already set, and make the change to `bypassPermissions` through the query object `q` when you are ready:

```typescript
await q.setPermissionMode("bypassPermissions");
```

For as long as the session remains in plan mode, your `canUseTool` callback keeps receiving most file-tool edits outside protected paths. After the change, Claude has full system access, so do this only in a controlled environment.